So that reported costs reflect what a customer's organization would be metered, each request in an agent loop is split in two: its earlier prompt is charged as a cache read and its new tokens as a 5-minute cache write. A consultation with an advisor model involves no cache, so its recorded tokens set its price. List prices apply throughout, and totals are given per attempt. This is the costing behind Anthropic's internal agentic-coding benchmark.